**Worked example: a three-brand comparison and a wrong page**

A user working with the QuickDesign CLI asks Claude to "compare X, Y, Z's ads." Searches of Spy Brands, QuickDesign's competitor ad library, find X but return nothing for Y or Z.

Following the QuickDesign skill, Claude lists both misses in one multi-select `AskUserQuestion`. It avoids two separate prompts, and it adds neither brand before asking. The user selects both.

Claude finds Y's Facebook page through a web search and runs `quickdesign spy add <facebook-input> --human`. During the call, QuickDesign's backend (the BFF) asks Claude Opus 4.6 for the most specific of 20 seeded category labels. Passing `--category <slug-or-uuid>` would have overridden that pick.

The BFF never checks that a page belongs to the brand the user meant, so Claude shows the result before going further:

```
✓ Registered "<page name>" (id=<uuid>, slug=<slug>, category=<llm-pick>)
   First ads:
   - "<ad 1 title>"
   - "<ad 2 title>"
```

Suppose the page name and ad titles plainly belong to a different company. Claude says so immediately. With no `spy remove` command available yet, the entry needs manual cleanup, so Claude copies the UUID from the output above and gives the user the statements to run:

```sql
DELETE FROM spy_brand_ads WHERE brand_id = '<uuid>'; DELETE FROM spy_brands WHERE id = '<uuid>';
```

The user executes them in the SQL Editor of Supabase Studio. Claude leaves that step to the user because CLAUDE.md in the project bars agents from the live database.